Someone who wants to find a domain name for a new idea, or who wants to manage a Squarespace store's orders, products and customers without leaving Claude, can do both through a single plugin. Its marketplace description reads: "Find a domain name for your next idea, and run your Squarespace store's orders, products and customers, all from Claude." That plugin is called Squarespace, and its page in the Claude marketplace is claude.com/marketplace/plugins/squarespace.